A coding tutor app wants to render Claude's explanation live, draw a divider if a different model picks up the reply, and label the finished reply with the model that produced it. Each of those needs can be met from the stream: incremental display, a marker at the handover, and identification of the answering model. A handover occurs only after a refusal from a safety classifier, on a request that set `fallbacks`. The pattern is streaming a response with server-side fallback, a beta feature of the Claude API.